`again.md`, a prompt used by the pull request review crew in anthropics/claude-quickstarts, directs the agent's attention to what a change took out. It lists comments, checks, and clean-up or restore steps as the removed material to read. The prompt treats each removed item as a promise, and the agent must test whether the new code still keeps it, "every except and fallback branch included".